Real-time calls without batch jobs take four IAM statements on Claude Platform on AWS when requests are signed with SigV4. One allows the `aws-external-anthropic` actions `CreateInference`, `CountTokens`, `GetModel`, `ListModels` and `GetWorkspace` on `arn:aws:aws-external-anthropic:*:*:workspace/*`. Another allows `aws-external-anthropic:ListWorkspaces` and `sts:TagGetWebIdentityToken` on `"*"`. A third allows `sts:GetWebIdentityToken` on `"*"`, conditioned on `aws:CalledViaLast` equaling `aws-external-anthropic.amazonaws.com` and `sts:IdentityTokenAudience` matching `https://api.anthropic.com` or `https://platform.claude.com`. The fourth is the batch denial:

```json
{
  "Effect": "Deny",
  "Action": [
    "aws-external-anthropic:CreateBatchInference",
    "aws-external-anthropic:GetBatchInference",
    "aws-external-anthropic:ListBatchInferences"
  ],
  "Resource": "*"
}
```